More than 9,000 client deliverables had been generated with Claude when Anthropic published its case study of one automotive company's dealer website work. Blog posts and landing pages for dealers could be turned around on the same day, the case study says, with search engine optimization (SEO) performance maintained. This work ran through the managed services platform of Cox Automotive.